An MCP client that received a task handle instead of a tool result needs a way to check on that work later. It sends the task's identifier, and nothing else, as the string `taskId` in the `params` of a JSON-RPC request. In the Tasks Extension proposal SEP-2663, dated 2026-04-27 and now Final, the method for this request is `tasks/get`:

```json
{
  "jsonrpc": "2.0",
  "id": 2,
  "method": "tasks/get",
  "params": {
    "taskId": "786512e2-9e0d-44bd-8f29-789f320fe840"
  }
}
```

Protocol changes made after finalization do not appear in the proposal, so implementers check the current Model Context Protocol specification and its changelog.